**When outside participants can reach a Claude Tag bundle's connectors**

People from another company can end up served by an organization's connectors through Claude Tag. Suppose an admin attached a bundle of access directly to an internal Slack channel, and the channel was later shared externally. The older attachment still counts. After Claude is turned on in the shared channel, the bundle is in force, and Claude may use its connectors on behalf of the outside participants too. This is how directly attached bundles behave in channels shared through Slack Connect.